**`microsoftAuthBroker` and the local Microsoft 365 connector**

`microsoftAuthBroker` is a Claude Desktop on 3P setting that affects the local Microsoft 365 connector. That connector performs its own Microsoft Entra sign-in through the OS identity broker, the operating system's built-in Microsoft sign-in component, and falls back to the system browser where the broker is unavailable. With `microsoftAuthBroker` set to `required`, the connector's sign-in fails rather than falling back. This value needs Claude Desktop 1.49585.0 or later.